A CI job has no interactive terminal, so nobody can answer the approval prompt that `ant apply` normally shows before syncing file-declared agents, skills and other Claude API resources. In that setting the CLI outputs the plan and halts, reporting `cannot ask for confirmation without a terminal; re-run with --yes to apply, or --dry-run to see the plan only`. To have the changes go through unattended, skip the prompt by passing `--yes`:

```bash
ant apply --yes .
```